**Q: I'm new to this. When I run `/kb-article` from Anthropic's customer-support plugin, what is it supposed to do between my request and the finished draft?**

The skill lays out a four-step workflow for Claude. First comes understanding the source material: the problem, the solution, who is affected, how common it is, and which article type fits. Second is drafting the article, following the template for that type along with the skill's formatting standards and searchability practices. Third is generating the article, which means presenting the draft with metadata such as title, type, category, tags and audience. Fourth is offering next steps, such as drafting a companion article or adjusting the technical depth. This workflow is defined in the `/kb-article` skill of the customer-support plugin in anthropics/knowledge-work-plugins.